Yuki maintains an MCP (Model Context Protocol) server for a mailbox and is deciding what to send when a new message arrives. Sending the whole email seems convenient, because the agent would then have everything at once.

SEP-3415, the MCP Events extension proposal created 2026-10-05, advises the opposite. Servers SHOULD keep event payloads (the data delivered with each event) minimal: enough to identify and triage the event, and not the full content. For an email event that means the sender, the subject and a message ID, without the body. When the client needs the full message, it fetches it with tools.

Two reasons support this design. Small payloads reduce PII exposure in event infrastructure such as logs, queues and buffers, and they limit the surface for prompt injection. Yuki should deliver those three triage fields and offer a tool that retrieves the body on demand.